A wedding photographer's studio assistant gets a crowded reply from Claude. It asks for `retouch_album`, which takes eight minutes, and for `get_client_notes`, which is instant. It also has a `server_tool_use` block with no result, and `stop_reason` is `tool_use`. The developer wonders whether the pending call forces the app to finish the retouching first.

It doesn't. On the Claude Messages API, the usual rule holds: every `tool_use` block in the response is answered in one `user` message. With async tools, a call's first result in that message can be a running result. So `get_client_notes` gets its final `tool_result`, `retouch_album` gets a `tool_result` with `status: "running"`, and the request goes out with the wait tool declared in `tools`. The API runs the server tool call on that request, and an `mcp_tool_use` call would be handled the same way. The message can't include user text while that call is unfinished.